**Verifying a pending bucket with AWS credentials**

An AWS access key ID, secret access key and session token, together with a workspace ID, are the inputs for a SigV4-signed POST to the host `aws-external-anthropic.$AWS_REGION.api.aws` that verifies a pending storage bucket and makes it available.

```bash
curl https://aws-external-anthropic.$AWS_REGION.api.aws/v1/organizations/external_storage/$EXTERNAL_STORAGE_ID/activate \
    -X POST \
    -H 'anthropic-version: 2026-10-21' \
    -H 'anthropic-beta: efs-2026-10-01' \
    --aws-sigv4 "aws:amz:$AWS_REGION:aws-external-anthropic" \
    --user "$AWS_ACCESS_KEY_ID:$AWS_SECRET_ACCESS_KEY" \
    -H "x-amz-security-token: $AWS_SESSION_TOKEN" \
    -H "anthropic-workspace-id: $ANTHROPIC_AWS_WORKSPACE_ID"
```

This is the Claude Platform on AWS form of the beta Activate External Storage method. Here `$EXTERNAL_STORAGE_ID` takes the form `arn:<partition>:s3:::<bucket_name>` when the storage's `provider_config.type` is `aws`.